**The redocly-api-docs skill (Redocly plugin for Claude)**

`redocly-api-docs` belongs to the Redocly plugin in the Claude marketplace and is used when adding or changing API reference docs in a Redocly project. It covers rendering an API description written as OpenAPI, AsyncAPI, GraphQL or SOAP (WSDL). The skill also deals with the URL of that reference, its place in the sidebar or navbar, and code samples.